**Claude Code VS Code extension and CLI: what they share**

The Claude Code VS Code extension and the Claude Code command-line interface (CLI), which runs in a terminal, share your conversation history and Claude Code settings. A task started in one can therefore be continued in the other. The two aren't identical: some commands and the `!` shell shortcut are available only in the CLI. To use them, run the CLI in VS Code's terminal.